**I already have a `handle_editor_tool` function that does the file operations. How do I connect it to the response from the Claude Python SDK?**

Iterate over `response.content` from your Messages API call and pick out the blocks whose `type` is `"tool_use"`. Those are the text editor tool calls; pass each to your function and wrap what it returns in a `tool_result`:

```python
# Process tool use in Claude's response
for content in response.content:
    if content.type == "tool_use":
        # Run the tool based on command
        result = handle_editor_tool(content)

        # Return result to Claude
        tool_result = {
            "type": "tool_result",
            "tool_use_id": content.id,
            "content": result,
        }
```

The type check matters because `response.content` can also hold `text` blocks. Your handler receives the whole block, so it can read `content.input` for the command and path. Copying `content.id` into `tool_use_id` links the result to its call, and the finished dictionary goes back to Claude inside a `user` message.